**Decision guide: which review skill gets the agreement?**

`/commercial-legal:review`, a skill in the Commercial Counsel plugin of Anthropic's claude-for-legal repository, sends each inbound contract to a specialised review skill. The decision rests on document titles, which the skill tells Claude to collect before reading the body: the main title first, then those of all exhibits, schedules, addenda and attachments. Words in the body are not to be relied on alone, because a 40-page Master Services Agreement can say "confidential" throughout without being a non-disclosure agreement (NDA).

**Does the title of the main agreement contain Non-Disclosure, NDA or Confidentiality Agreement?** It goes to nda-review. This rule applies only when that document is the main agreement.

**Does a title contain Master Services Agreement, Professional Services, Statement of Work or Consulting Agreement?** It goes to vendor-agreement-review.

**Does a title contain Subscription, SaaS, Cloud Services, Order Form with auto-renewal, or Software License with recurring fees?** It goes to saas-msa-review, which operates as an overlay on vendor-agreement-review.

**Is there a Data Processing Addendum or Data Processing Agreement (DPA)?** It is noted for the data protection section of vendor-agreement-review, whether it is an exhibit or stands alone.

**Is there a Service Level Agreement (SLA) attached as an exhibit?** It is noted for the SLA section of saas-msa-review.

**Do the titles leave the structure genuinely ambiguous?** A document titled only "Agreement", with no exhibits listed, is the typical case. Claude is told to read the first two pages of the body to settle the question, then stop and route.

More than one question can be answered yes for the same agreement, in which case multiple skills may apply.